**Making an organization's mods run after user-installed mods**

To have a managed plugin's mods run after all the mods a user has installed in Claude Code, put the plugin's id in an ordered list, and the listed plugins run in that sequence. Check that the id isn't also in `prependPlugins`, the list for mods that run before user mods, because an id present in both places is prepended. The key for this run-after list is `appendPlugins`.